How much dynamic workflow activity fits in one session when a self-hosted Claude Managed Agents server keeps its defaults? The session can hold 10 open runs, and those runs together can have 128 agents at the same moment. Any one run can have 64 agents simultaneously and can start 1000 agents overall. In that order, the numbers come from `workflows.max_open_runs`, `workflows.max_live_threads`, `workflows.max_live_threads_per_run`, and `workflows.max_agents_per_run`.